**Troubleshooting: keyword JSON that will not parse in the Pinecone RAG recipe**

*Applies to:* the Python notebook "Retrieval-augmented generation using Pinecone" in the Claude Cookbook (February 18, 2024), which calls the older claude-2.1 model through `client.completions.create`.

*Symptom:* `json.loads` fails on the search keywords that Claude generated from the user's question. The recipe has Claude return those keywords as a JSON object so that code can extract them easily. The working sequence looks like this, where `get_completion` sends a prompt string to claude-2.1 and returns `completion.completion`, and `create_keyword_prompt` builds the prompt:

```python
import json

keyword_json = "{" + get_completion(create_keyword_prompt(USER_QUESTION))
data = json.loads(keyword_json)
keywords_list = data["keywords"]
```

*Check the leading brace.* The keyword prompt finishes with `\n\nAssistant:{`, which starts the JSON object so that claude-2.1 carries it on. Because that first `{` is part of the prompt, the code must add it back with `"{" +`. Parsing the bare completion leaves the object without its opening character.

*Check the f-string escape.* Inside a Python f-string the literal brace is written twice. The prompt's last characters in code are:

```python
\n\nAssistant:{{"""
```

*Check the turn markers.* Every prompt the recipe passes to `client.completions.create` is one string starting with `\n\nHuman:` and containing a final `\n\nAssistant:` turn. In the keyword prompt the brace follows `Assistant:` directly. The later answer prompt ends at `\n\nAssistant:` with nothing after it.

*Check the key name.* The prompt requests one property called "keywords", and the parsing code reads `data["keywords"]`, so the two must agree. The recipe calls `print(keyword_json)` before parsing, which shows exactly what string `json.loads` will receive.